At a software company, a front-end developer has interface mockups on Anthropic's standalone design site. Her organization has zero data retention (ZDR) for Claude Code, and she asks two things: can she transfer the mockups, and does that arrangement extend to them afterward?

Claude Design now lives inside Claude as an artifact type, and its standalone site, claude.ai/design, closes on December 14, 2026. Anthropic's changelog entry of December 1, 2026 says that organizations with ZDR for Claude Code can move projects once an Owner turns on artifacts. After an Owner does that, the developer, as the project's owner, chooses Move to Claude in the project. The answer to her second question is no, because ZDR doesn't cover artifacts. A move also can't be undone, and her other option is to download the project as a ZIP.